Two co-investigators disagree over a participant's rash. One says that it was predictable from how the drug works, so it should count as expected. The other wants to know whether it has actually been seen before. The clinical trial protocol template in the clinical-trial-protocol skill of Anthropic's anthropics/healthcare repository sides with the second approach. Expectedness of an adverse event is assessed from awareness of adverse events previously observed, "not on the basis of what might be anticipated from the properties of the study intervention."

To give such questions a fixed reference point, the template instructs protocol writers to identify where the reference safety information used to determine expectedness comes from. Its examples are the Investigator's Brochure (IB) and approved labeling. With that document named in the protocol, the co-investigators check the rash against what was previously observed rather than against reasoning about the drug's properties.